A consultancy's engineers clone client projects every week, and some arrive with configuration files that relax the limits on Claude's shell commands. The IT manager has been opening each repository by hand to check.

Claude Code v2.1.285 or later can ignore some entries that loosen Bash sandboxing in a repository's `.claude/settings.json` and `.claude/settings.local.json`. In managed settings, the organization's deployed policy, she sets `sandbox.enabled` to `true` and makes either of two changes: `sandbox.network.allowManagedDomainsOnly` to `true`, or `sandbox.allowUnsandboxedCommands` to `false`. This policy makes both, although one is enough:

```json
{
  "sandbox": {
    "enabled": true,
    "allowUnsandboxedCommands": false,
    "network": { "allowManagedDomainsOnly": true }
  }
}
```

`allowUnsandboxedCommands` can also be set to `false` with the `--settings` flag, unless managed settings set it to `true`.